Amara freelances on mobile apps and is careful about what she adds to her tools for good. She is curious about one of the Claude Code add-ons in Anthropic's playground repository but wants to see it run just once before deciding anything.

Claude Code's `--plugin-dir` flag suits a trial like this, because it loads a mod for a single session. A mod is a plugin with a hooks module that can change Claude Code's behavior and draw its own UI. Amara clones the anthropics/claude-code-playground repository, enters the mods folder, and points the flag at the mod's directory:

```bash
git clone https://github.com/anthropics/claude-code-playground.git
cd claude-code-playground/claude-code/mods
claude --plugin-dir ./token-weather
```

This example starts Claude Code with `token-weather`, which draws a live forecast of the context window above the prompt. Her Claude Code version must be 2.1.287 or later.